Six chores sit on the wiki of a car-rental company's platform team: count the company's Claude add-ons, ship new builds, switch people back to an older build, decide who gets what, pull files for review, and vet a Git collection before hooking it up. A developer wants to script all of them.

The Plugins API covers that list for a Claude Enterprise organization. It can inventory the organization's plugins, publish plugins and new versions from the team's own pipelines, and choose which version members are served. It also controls who can use each plugin, downloads plugin files for review, and checks a Git marketplace before it is connected. Requests authenticate with an Enterprise Admin API key.

Eligibility needs confirming first. Only Claude Enterprise organizations can use the Plugins API. Claude Platform (Claude Console) organizations cannot, and neither can organizations with HIPAA readiness enabled.